`unrestricted` is the `enforcement_status` value for a Claude Platform user profile (the record for one end customer) that shows no open restriction or ban from Anthropic. On Claude Platform on AWS, that value proves little. A profile there might display an open action correctly, or it might return `unrestricted` alongside an empty `enforcement_actions` list while a restriction or ban is open. Code running against Claude Platform on AWS shouldn't depend on either field to report actions.